**Does a zero data retention arrangement with Anthropic extend to Agent Skills?**

It does not. Zero data retention (ZDR) arrangements don't cover Agent Skills, the feature that extends Claude through organized folders of instructions, scripts, and resources. The feature is not ZDR-eligible.

Two kinds of data are affected: Skill definitions and execution data. Anthropic keeps both under its standard data retention policy. So when you create a custom Skill through the Skills API, or run a Skill by listing it in the `container` parameter of a Messages request with the code execution tool, expect standard retention for that Skill data rather than ZDR terms.